**Q: Windows, Git Bash. I read that Claude Code's auto mode no longer just asks or refuses on something like `cd out && rm -rf *`. Accurate?**

Accurate as of Claude Code 2.1.358. That release improved auto mode on Windows for an `rm` in Git Bash whose target isn't written out in the command, as in this example:

```bash
cd out && rm -rf *
```

Here the files being removed aren't named; the command changes directory and then uses `*`. Starting with 2.1.358, auto mode checks such an `rm` instead of asking you or refusing to run it.